**`json.loads()` after a raw-schema call in Python**

With Anthropic's Python SDK, `client.messages.create()` can request structured outputs (a response that follows your JSON schema) through `output_config`, and it leaves parsing to your code. Select the first block of type `"text"`, then decode it into a dict.

```python
import json
import anthropic

client = anthropic.Anthropic()
schema = {
    "type": "object",
    "properties": {"email": {"type": "string"}},
    "required": ["email"],
    "additionalProperties": False,
}
response = client.messages.create(
    model="claude-opus-5-6",
    max_tokens=1024,
    messages=[{"role": "user", "content": "Extract the address: write to john@example.com"}],
    output_config={"format": {"type": "json_schema", "schema": schema}},
)
text = next(block.text for block in response.content if block.type == "text")
contact = json.loads(text)
```